Which parts of a Claude Platform organization can code control? Member roles, invites, workspaces and workspace membership, and API keys can all be managed programmatically, and so can service accounts, federation issuers and federation rules. All of this belongs to the Admin API. Before automating service accounts, federation issuers or federation rules, obtain an `org:admin` access token, because no other credential is accepted for managing them.